When a Terraform variable carries a secret into a vault credential, its declaration should include `ephemeral = true`. This applies to variables feeding the write-only arguments of the beta Anthropic Terraform provider's `anthropic_beta_vault_credential` resource, which send a value to the API while keeping it out of plans and state. Those secret arguments include `secret_value_wo` and `token_wo`.

```hcl
variable "vault_secret" {
  ephemeral = true
}

# In the anthropic_beta_vault_credential resource:
#   secret_value_wo = var.vault_secret
```